On the shared drive of a hotel group's concierge-bot team sits an older setup file from a colleague. The developer creating a fresh Amazon S3 bucket wonders whether it would do, especially since the header of the file she just downloaded names a region she didn't pick.

For a new bucket used as customer-owned storage in Enterprise Frontier Safeguards (EFS, in beta), which holds a workspace's Sealed Safety Data, only the file from the Claude Console's **Connect storage** dialog should run. It creates seven IAM roles. The region entered in the dialog is where everything gets created, whatever the header says.

Had she already run an earlier file that creates roles with fixed names, the troubleshooting entry for customer-owned storage titled "Test setup says that Anthropic could not assume the verify role" would cover her case.